The comment headed **Claude PR Steward** is what PR Steward, the Claude Code agent that works on GitHub pull requests you open, posts when it first starts on a pull request. After that, it posts progress comments: one before a piece of work and one after. Claude writes the progress comments, so the wording varies instead of following fixed text.